**My message builder puts text first and everything else after. Will that work for tool replies?**

*It's a shared helper for all our Claude API calls.*

It needs a special case. In a user message that returns tool output, every `tool_result` block has to come first in the content array, and any text follows the last one. A leading block like `{"type": "text", "text": "Here are the results:"}` causes a 400 error. When the assistant turn called only client tools (tools that your code runs), this layout is correct:

```json
{
  "role": "user",
  "content": [
    { "type": "tool_result", "tool_use_id": "toolu_01", "content": "15 degrees" },
    { "type": "text", "text": "What should I do next?" }
  ]
}
```

If that turn also called a server tool that has no result block yet, send only `tool_result` blocks and no text.